Strong organic adoption by enterprises followed the April announcement of Anthropic's integration with Amazon Bedrock, by Anthropic's own account. The company made that claim on September 28, 2023, the day it announced Claude's general availability on the service to every Amazon Web Services customer. The adopters it listed as examples for that period included LexisNexis, Lonely Planet and Ricoh USA.